# Troubleshooting: "Your current network can't access this organization"

**Symptom.** The Claude Console or Claude in a browser shows a page titled **Your current network can't access this organization**.

**Cause.** Your organization uses IP allowlisting (beta), which permits access only from listed IP ranges, and your present address is outside them.

In the steps below, "admin or owner" means only an owner or primary owner if you are in a Claude Enterprise organization, since Enterprise admins can't change the list.

1. **Switch to a listed network.** Join the office network or VPN and click **Try again**. Reload the page if that button isn't shown.
2. **Ask a colleague.** An admin or owner who is on a listed network can add your address.
3. **Repair the list yourself.** This works if you are an admin or owner and your organization selected the checkbox that opens the settings page to any IP address (**Allow admins to access this settings page from any IP address** in the Claude Console, or **Allow owners to access this settings page from any IP address** in claude.ai). Click **Open IP allowlist**, or go to the Security page in the Claude Console or **Organization and access** in claude.ai. Click **Add it** to add your current address, or switch the allowlist off. Then click **Save** and confirm. Access may not return for up to 15 minutes.
4. **Contact Anthropic.** When no admin or owner can get to the settings page, ask Anthropic support at support.claude.com to turn the allowlist off.